**Banner says "This is a beta tunnel". Can I upgrade it in place?**

You can't; it has to be replaced. On a Claude Enterprise MCP tunnel's page in claude.ai (**Organization settings > Tunnels**), the banner "This is a beta tunnel" means the tunnel runs either Helm chart 2 or earlier, or the Docker Compose file from the research preview. The path for such a tunnel is to set up a new one next to the old install and keep the old tunnel working until the replacement is done. Leave the old install's chart unchanged throughout, since with Argo CD or `helm template` nothing stops chart 3 from replacing it.